To share a Claude plugin with a group, a user needs two things: an Enterprise plan and an admin who has allowed it. Until the admin turns that option on, groups are not available as recipients. Users on a Team plan share a plugin by choosing specific colleagues. The Enterprise capability that requires the admin's action is plugin sharing with groups.